# Design note: server-side state for MCP webhook delivery

This note is for authors of MCP servers and server SDKs who implement the webhook mode of SEP-3415, the Events Extension (created 2026-10-05, status Final, kept as a record of the accepted design).

**What the payload cursor promises.** The `cursor` in a webhook body is a watermark. Every event at or before that position has been acknowledged by the endpoint or abandoned by the server. It is not the position of the event that carries it. Clients store each cursor they receive and send the latest one on refresh, so every value that the server emits has to be safe to resume from, whatever the arrival order.

**What the server tracks.** The watermark comes from the in-memory retry queue. For each active subscription, the server keeps the upstream position and acknowledgement status of in-flight events, and it leaves `cursor_N` out of event N's payload until all earlier positions are acknowledged or given up on. A server SDK has to implement this bookkeeping. The state is scoped to the subscription's TTL, disappears on restart, and is rebuilt when the client refreshes.

**When to give up.** Servers SHOULD limit both the number of attempts and the total retry window, and SHOULD NOT retry forever. An example is 3 to 5 attempts within 10 to 15 minutes at most. An exhausted event counts as abandoned for the watermark, and cursor replay can recover it where the upstream is durable.

**When to suspend.** A server MAY suspend delivery after repeated failures, at a threshold it defines, and reports this as `deliveryStatus.active: false`. The guidance favors a sustained failure rate over a meaningful sample instead of a fixed count, such as more than 95% failures in a rolling 60-minute window with at least 100 attempts. Suspended time pauses the retry window without consuming it.